**`BetaAutoResumeMiddleware` (Anthropic PHP SDK)**

`BetaAutoResumeMiddleware` is a middleware in the Anthropic PHP SDK that resumes stopped turns. It was added in version 1.25.0, dated 2026-12-22. Threads gained a related ability in that release: resuming a turn from its token. Version 1.25.0 was also where the SDK added API support for resumption, which continues a response that stopped at a limit when a request sends the `resumption-2026-10-08` beta and enables `resumption`.